# Briefing: Zoom IQ Classic OAuth Scopes

**Subject.** Zoom's classic OAuth scopes are named permissions tied to lists of APIs. This briefing summarizes the Zoom IQ group as recorded by the partner-built Zoom plugin in Anthropic's anthropics/knowledge-work-plugins repository.

**Naming.** Zoom IQ scope names begin with `iq_`. The families include `iq_account`, `iq_coaching`, `iq_comment` and `iq_conversation`. Many of their APIs appear twice under a scope, once as the current version and once tagged [Deprecated].

**Account settings.** `iq_account:read:admin` ("View all account settings information") is associated with Get indicators settings, current and deprecated.

**Coaching.** Get conversation scorecards, again in both versions, is the API for `iq_coaching:read` ("View your coaching information") and for `iq_coaching:read:admin` ("View all coaching information").

**Comments.** The read scopes, `iq_comment:read` and `iq_comment:read:admin`, go no further than Get conversation comments. The write scopes, `iq_comment:write` and `iq_comment:write:admin`, keep that API and add three more: Add new comments to the conversation, Edit conversation comment, and Delete conversation's comment. All four operations are listed in current and deprecated form.

**Conversations.** `iq_conversation:read` ("View your conversations information") and `iq_conversation:read:admin` ("View all conversations information") share five APIs:

- List conversations
- Get conversation information
- Get conversation interactions
- Get conversation content analysis
- List scheduled meetings

The first four each have a deprecated counterpart under these scopes. List scheduled meetings has none.

**Point to note.** Several APIs with "conversation" in their names fall outside the `iq_conversation` read scopes. Scorecards belong to the coaching family and comments belong to the comment family.